**I have a meeting with our risk owner about Claude Enterprise connectors next week. What should I write down beforehand, and what do I bring?**

Start with a simple table that has one row per connector, meaning each application Claude will be linked to. Record the connector, who gets it, and its depth, which is either read-only or read-write.

Bring the risk owner every row that has write access. For each one, include three things: the workflow that needs write access, the group that carries it, and the read-versus-write risk framing. That framing is that read access is the lower-risk level and lets Claude see the system, while write access lets Claude, acting as the member, change or overwrite information in it.